A user of Anthropic's claude-for-legal corporate-legal plugin who wants to add or refresh just one practice area passes `--module [m&a | board | public | entities]`. Starting over completely, with every section overwritten, calls for `--redo`. For context on a particular deal without the house setup, there is `--new-deal`, which is limited to the M&A module. Checking integrations again uses `--check-integrations`. These four options all belong to the plugin's setup skill, cold-start-interview, run as `/corporate-legal:cold-start-interview`.